An HR systems lead at a publishing house suspects that some paid Claude seats sit idle while a few departments use the tool heavily. She has been polling managers by email. Analytics chat, an Enterprise plan feature that needs analytics dashboard permissions, answers these questions from the organization's usage data. About seats and users, she can ask Claude "What's our seat utilization rate?", "Which seats haven't been used in 30 days?", "Who are our top spenders?", "Who are our least active users?" and "How many pending invites do we have?" About groups and teams, she can ask "Show me spend by group," "Where are we getting the most value per seat?" and "Which teams doubled their Claude usage this month?" Lists of individual users return up to 20 users at a time.